**Counting the jobs still in progress**

A translation agency's portal shows "jobs in progress" for each client project. The developer removes a job from the count whenever it pauses, so the number drops to zero and then jumps back up.

The jobs are workflow runs in Claude Managed Agents (beta): executions of programs that an agent writes to run many agents. The platform has a precise term for what the portal wants to count. A run is **open** from its `workflow_run.created` event until its `workflow_run.status_ended` event, and this holds whether it's running or idle (paused).

The fix is a set keyed by `workflow_run_id`. Add the ID on `workflow_run.created`, delete it on `workflow_run.status_ended`, and leave the set alone on `workflow_run.status_idle`. A session can have several runs open at once, so the set can hold more than one entry.